# Worked example: onboarding a customer who serves Claude to others

A platform on Claude Platform signs a customer, Larkfield Software. Larkfield's staff use Claude internally, and Larkfield also serves Claude to customers of its own. It is eligible for Enterprise Frontier Safeguards (EFS) and wants it.

**Scope.** The platform's onboarding steps can give EFS to Larkfield's internal use and nothing beyond it. The platform has Larkfield tell it which requests are internal. When Larkfield asks about EFS for its own customers, the platform takes the question to its Anthropic account team.

**Profiles.** The platform sets up two user profiles and records the purpose of each.

- Profile A goes through the onboarding steps for internal use only. Larkfield's internal requests use it and pass through a workspace with EFS on.
- Profile B covers every request from Larkfield's customers. These pass through the workspace without EFS, and the platform treats the whole group as one customer without EFS, so Profile B isn't marked as eligible.

**A shortcut that isn't allowed.** An engineer proposes sending both streams through the EFS workspace to simplify routing. The platform refuses. EFS would apply to every request in that workspace, and the platform's bucket would hold the safety data.

**A check before launch.** The platform has Access Transparency on for its whole organization. With Access Transparency on at that level, or on the workspace without EFS alone, Anthropic can refuse Profile B's requests because the profile isn't approved. The platform asks its Anthropic account team how to serve this traffic before it sends any of it.